**Managed settings and same-named features in Claude Code**

Managed settings are a way for an organization to deploy skills, subagents, or MCP servers to Claude Code. When skills, subagents, or MCP servers share a name, only one of them applies. If one of the duplicates was deployed by your organization through managed settings, Claude Code uses it over any version that you saved for yourself or in the project.